The Anthropic SDK's retry setting raises, lowers, or switches off automatic retries of Claude fast mode `429` errors, and its name depends on the language. Python uses `max_retries`, TypeScript and PHP use `maxRetries`, Java has `.maxRetries()`, C# has `MaxRetries`, Go has `option.WithMaxRetries()`, and Rust has `.max_retries()`. In Python, `with_options` applies a value to one call:

```python
client = anthropic.Anthropic()

message = client.with_options(max_retries=0).messages.create(
    model="claude-opus-5-5",
    max_tokens=1024,
    speed="fast",
    messages=[{"role": "user", "content": "Hello"}],
)
```